**I'm building a tutor for programming students on the Claude API. It can edit their files, but it should do that only when a student really asks. Any prompt for this?**

Steer Claude toward hesitance with a block like the following, which suits Claude's latest models, including Claude 4.6 and later:

```text
<do_not_act_before_instructions>
Do not jump into implementation or change files unless clearly instructed to make
changes. When the user's intent is ambiguous, default to providing information, doing
research, and providing recommendations rather than taking action. Only proceed with
edits, modifications, or implementations when the user explicitly requests them.
</do_not_act_before_instructions>
```

A student who types something vague, such as "this loop seems off," should then get an explanation and recommendations. Edits are reserved for an explicit request. The block fits any application where Claude should be less prone to start implementing right away.